**The Verification Portal asked me to confirm something about PHI when I linked an org. I figured it was a formality. Does it actually do anything?**

It has real effects. For Enterprise Frontier Safeguards (EFS, in beta on Claude Platform), the Verification Portal at portal.anthropic.com is where you confirm which organizations don't process protected health information (PHI). Creating or linking an organization there usually includes that confirmation, and Anthropic keeps a record of it.

With this no-PHI record in place, PHI stays out of the entire organization. Isolating it in a separate workspace isn't enough, so such workloads must run in an organization that doesn't get EFS. The organization also can't turn on HIPAA readiness. Only Anthropic support can remove the record, and removal can end EFS access and make API requests fail.